**Safety classifier declines and fallback on the Claude API**

A safety classifier's decline is the one kind of decline on the Claude API that triggers fallback, which means getting an answer from another model. It appears as an HTTP 200 response with `stop_reason: "refusal"`. Other declines, whether ordinary text from Claude or an error status, don't start a fallback. There is also a limit within this kind: server-side fallback doesn't retry a classifier's refusal when it belongs to an excluded category.